# Security review memo: a long-term token block with two gaps

**Subject.** An administrator wants to stop IAM users from calling Claude in Amazon Bedrock with long-term bearer tokens. AWS calls these tokens Amazon Bedrock API keys. They let software call Bedrock without signing requests, and a long-term one lasts until its expiration date, or forever if it has none. The draft policy contains a single Deny statement for the `bedrock-mantle` endpoint and is attached to one IAM user.

**Finding 1: half of the endpoints are uncovered.** The same token is accepted by both Amazon Bedrock endpoints, and the two endpoints use separate IAM actions and condition keys. The policy therefore needs two Deny statements:

| Statement | Denied action | Condition key |
| --- | --- | --- |
| For `bedrock-mantle` | `bedrock-mantle:CallWithBearerToken` | `bedrock-mantle:bearerTokenType` |
| For `bedrock-runtime` | `bedrock:CallWithBearerToken` | `bedrock:bearerTokenType` |

Both statements set `Resource` to `*`. Both use `StringEquals` to match when the condition key equals `LONG_TERM`. The draft's existing statement is correct, and the `bedrock-runtime` statement must be added.

**Finding 2: the attachment point is too narrow.** On a single IAM user, the policy blocks that user's tokens and no one else's. The Amazon Bedrock console makes a fresh IAM user whenever it generates a long-term token, so any token generated there afterward belongs to a user that the policy never touches.

**Recommendation.** The account is a member account in AWS Organizations. Attach the two-statement policy to the account as a service control policy (SCP). An SCP blocks the long-term tokens of all IAM users in the account, and it also covers users who are created after the policy is in place.